**Thinking titles, progress updates and interleaved thinking**

Thinking titles are short status lines, streamed while Claude thinks, that say what it is working on. Progress updates are brief notes that Claude writes between tool calls; they come back as text, and the reasoning itself stays hidden. Interleaved thinking concerns the reasoning directly: Claude thinks between tool calls, considering each result before acting. All three belong to thinking on Claude Platform, where Claude works through a problem in thinking blocks before it answers.